Three different `POST` requests exist for user profiles on Claude Platform on AWS, and IAM treats each separately. Posting to `/v1/user_profiles` needs `CreateUserProfile`, posting to `/v1/user_profiles/{id}` needs `UpdateUserProfile`, and posting to `/v1/user_profiles/{id}/enrollment_url` needs `CreateUserProfileEnrollmentUrl`. The remaining routes are `GET /v1/user_profiles` under `ListUserProfiles`, plus `GET` and `DELETE` on `/v1/user_profiles/{id}` under `GetUserProfile` and `DeleteUserProfile`. Since these actions have account scope, a statement naming a workspace ARN does not grant them.